**Zero-margin quotes from a mislabelled ERP field**

A quote built on a field that merely repeats the selling price has no margin in it. The warning sign is a cost field matching the latest sales order price across every item. In that case the field is pointed out to the user and kept out of the cost basis, as in this example entry:

```markdown
`cost` (equals sell price on all 10 parts: not a cost basis)
```

A field with no value on any item is noted as empty, not missing. Claude receives both instructions from the `onboarding` skill of the Claude for Manufacturing plugin.